Before proposing one shared tool at the next leadership meeting, a chief of staff wants to check whether it is meant for a single department or for several. His company's finance lead and IT lead have both complained about tools built only for marketers. For monday, an AI workspace powered by Claude, the Claude Marketplace listing names its users directly. It says monday is used by PMO, IT, marketing, finance and operations teams across the enterprise. That list of five covers both of his colleagues as well as the marketing group. He can cite it in the meeting, stating that it is the listing's account of who uses monday.